A finance lead at a logistics company notices that the dollar figures developers see in Claude Code run higher than the invoice, because the company negotiated 15% off list price. She has been correcting the totals in a spreadsheet each month.

The `modelPricing` setting, which works only in managed settings and requires Claude Code v2.1.242 or later, removes that step. It takes two fields: `multiplier` and `overrides` (per-model rates). A flat discount needs only the first:

```json
{
  "modelPricing": {
    "multiplier": 0.85
  }
}
```

`multiplier` is a number greater than 0 and at most 10. It scales every cost Claude Code computes, whether or not an `overrides` row covers the model. A value below 1 is a discount and a value above 1 is a markup. Markups require v2.1.271 or later; earlier versions ignore a value above 1 with a warning.